**Cookbook recipe: a Ruby travel-planning chat on Amazon Bedrock**

**Goal.** Hold a multi-turn planning conversation with Claude Opus 4.6 on Bedrock's `bedrock-runtime` endpoint, using Anthropic's Ruby SDK and a bearer token instead of AWS credentials.

**Base recipe.** Pass the token as `api_key:` and the region as `aws_region:`.

```ruby
require "anthropic"

client = Anthropic::BedrockClient.new(
  api_key: "your-bearer-token",
  aws_region: "us-west-2"
)

message = client.messages.create(
  model: "us.anthropic.claude-opus-4-6-v1",
  max_tokens: 1024,
  messages: [{role: "user", content: "Hello!"}]
)
puts message.content.first.text
```

Pin the SDK at the last major version before API version `2026-10-21`. On Bedrock, models numbered 4.6 or lower don't support that API version and can answer it with a 400 error.

**Additions that the endpoint supports.** The Messages API call above can be extended with structured outputs for the itinerary, citations, or thinking. Tool use is supported too, including the Memory, Text editor, Bash and Computer use tools.

**Additions in beta.** A planning chat can grow long, and compaction on demand can summarize it. The feature is in beta, works on supported models only, and goes through the InvokeModel API. Resumable Messages is also in beta and also uses InvokeModel. Anthropic's SDK calls InvokeModel on this endpoint, so a client like this one is already on that API.

**Additions to leave out.** Travelers may want to share a link to a hotel photo or a brochure. Passing that link to Claude as a URL source won't work on `bedrock-runtime`, whether it points to an image or a document. The Files API is no workaround, since it is unsupported on this endpoint as well.